For people who work in Microsoft Teams, Anthropic has said that tagging @Claude there is coming soon. Once it arrives, Claude will read the Teams conversation, understand its context and reply in real time. This planned support belongs to Claude Tag, the product that Anthropic offers in Slack to Claude Enterprise and Team customers.